An economist writing Python in Domino wants her script to query a database, then read some files from a shared dataset, all from code and without manual downloads. She does not know which library or which client does each job.

The library is the domino-data Python SDK, also identified as `dominodatalab-data`, which provides programmatic data access in Domino. The Domino Data Lab plugin for Claude has a component about it, domino-data-sdk. That component covers `DataSourceClient` for SQL queries and object storage, `DatasetClient` for dataset files, and TrainingSets. Mapped to her script, the database query belongs to `DataSourceClient`, and the dataset files belong to `DatasetClient`. To bring the component into Claude, she uses "Add to Claude" on the plugin's page at claude.com/marketplace/plugins/dominodatalab.